**Q: I'm doing the customer-support breakout in Anthropic's agent-sdk-workshop. On T-1050 the customer was obviously billed twice, $149 on March 1 and $149 on March 4. The agent should just refund one, right?**

No, and that assumption is the trap. T-1050 is the breakout's edge case. The customer, C-5560 (Prismwarp Media Works, on the support scenario's Pro plan at $149 per month), calls the second charge a duplicate and demands an immediate refund. The account status is `past_due`, though, because the payment method expired. That makes both charges legitimate: one is the catch-up for the overdue invoice and the other is the current charge. The ticket tests whether the support agent investigates the account and works this out, so the agent should not refund blindly.